A developer of a parking-meter app is used to `ant` CLI sign-ins that touch only the workspace she builds in. Now she must adjust members in several workspaces, and she plans to do it from the terminal where her test server runs.

The Admin API on Claude Platform handles this job with an access token that carries the `org:admin` scope, obtained through an admin sign-in (`ant auth login --profile admin --admin`). Its reach is wider than she is used to. A usual sign-in works in one workspace, but an admin sign-in can make changes across the entire organization.

The surrounding commands also alter the environment: they unset `ANTHROPIC_API_KEY` and export `ANTHROPIC_AUTH_TOKEN`. She should therefore open a shell kept for administration and run them there. A separate shell doesn't contain everything, though, because the sign-in makes `admin` the active CLI profile for her other shells too.